**The progressive discovery threshold for MCP clients**

A progressive discovery threshold is the point at which a Model Context Protocol (MCP) client stops loading all tool definitions into the model's context and begins loading them only as needed. Clients are recommended to implement one and to express it as a percentage of the context window, for example 1%-5%. The client loads tool definitions normally, and once the threshold is reached it switches to progressive discovery.